Held-out signal can leak through scores alone, without anyone opening a test transcript. If the way test cases moved between rounds influences the next change to a Claude-powered app, information from the held-out set has entered the hill-climbing proposal. Focus cases should therefore be chosen from train data only, which means dropping the test rows before reading the per-case score history in `trajectory/scores.tsv`.